**A 0% reading for usage credits in Claude Code**

A reading of 0% is normal for someone who has a spend limit, has usage credits turned on, and hasn't spent any yet. From Claude Code v2.1.236, that figure is visible from the moment credits are on. Earlier versions hid it until the first spend and showed it only to Pro, Max, and Ultra subscribers, so Team and Enterprise members didn't get it. The reading comes from the usage-credits row of the `/usage` command.